A request to Claude Haiku 4.5 that allots 10,000 tokens for thinking may come back having used far fewer, which is normal behavior. For a guaranteed upper bound, the parameter to rely on is `max_tokens`, the only hard limit. The thinking allotment is just a target. In the Claude Messages API that target is `budget_tokens`, part of the deprecated extended thinking feature.